**`claude_project_ids` and upgraded projects**

The `claude_project_ids` filter in Claude Platform's Usage and Cost Analytics API (beta header `analytics-usage-cost-2026-08-24`) needs two entries for an upgraded project. A classic project bundles chats and has a `claude_proj_` ID. Upgrading it creates a project with a separate `chan_` ID, while the classic project's ID remains, so reports can list the project under each. Send both:

```text
claude_project_ids[]=claude_proj_...&claude_project_ids[]=chan_...
```

In cURL, the `-g` option sends the brackets as written.